Two colleagues at an escape-room chain disagree about connecting their Compute Engine hint generator to the Claude API through its Google identity. One prefers clicking through a browser, while the other prefers API calls and worries that this route needs different settings.

Workload Identity Federation takes the same values either way. In the Claude Console, open `platform.claude.com/keys/workload-identity`, click **Connect workload** and pick the **Google Cloud** tile. The wizard covers three steps: registering the issuer (Google, as the trusted token signer), creating an Anthropic service account, and creating a federation rule that links matching Google tokens to that account.

The issuer and rule values entered there, such as the issuer URL `https://accounts.google.com` in discovery mode and the `sub` and `email` matches, are also what goes to the Admin API. Users of Claude Models on Google Cloud (Anthropic managed) skip this setup and authenticate with Google Cloud credentials.